A logistics company buys all of its cloud services through AWS. Its developer wants an agent that investigates delayed shipments, but finance has asked that the charges arrive from AWS and that no new vendor invoice appear. The team's services already authenticate with AWS credentials, and the developer would like the agent calls to do the same.

Claude Managed Agents on Amazon Bedrock fits these constraints. It is available there in beta, and AWS both operates the service and bills for it. The developer's code sends its requests to Amazon Bedrock and signs them with AWS credentials.

In Python, the client is created like this:

```python
from anthropic import AnthropicBedrock

client = AnthropicBedrock()
```

The client looks up credentials through the default AWS credential chain, and the requests are signed with an IAM role's credentials.